**Q: Saved "Allow" for my connectors in Slack and now I regret it. How do I undo that?**

Open the Claude app in Slack and select its **Home** tab. That is where you change the saved answer for personal connectors, the tools on your own claude.ai account that Claude Tag can use for your requests in channels. The tab gives three options: **Auto mode**, **Ask every time** and **Allow with review**. To return to how things were at the start, pick **Ask every time**, which is the setting in place before any choice is saved. If you would like Claude to proceed but show you every result before it posts to the channel, pick **Allow with review**.